Some requests ask for a complete Pigment application to be built from scratch, and others stretch across multiple modeling phases. Either case is the cue for the same skill in the Pigment plugin for Claude. That skill carries the planning label, and its name is `building-a-full-application`.